**MCP tool errors that the person has to decide**

An MCP (Model Context Protocol) tool error that depends on a decision by the person using Claude should tell Claude to ask that person. Consider a room booking server where a staff member requests a room on a holiday, when the office is closed. Only the staff member knows which other day would work. The error message can read: "The office is closed on January 1. Ask the staff member to choose another day."